Both the recruiting system and the IT ticket queue at a greenhouse grower try to bring new agronomists into Claude. Whichever runs second gets a 400 and logs a failure, although the person has the email or is already using the product.

This is the Admin API refusing a repeat. In a Claude Enterprise organization, `POST /v1/organizations/invites` returns 400 in two duplicate cases: the address has an invite that is still pending, or the address belongs to an existing member. The error names that existing resource, so the developer can tell whether it points to an invite or a member.

The second system should read the error and mark the task as already covered. It should not treat every 400 that way, because the endpoint also returns 400 when a plan with a finite seat pool has no free seat. Outstanding invites can be checked with `GET /v1/organizations/invites` and `statuses[]=pending`, which needs `read:members`.